A proven workflow is the explanation Anthropic gives for how a performance review process became a Claude Cowork skill in 45 minutes. The HR team involved had done the reviews manually often enough to recognize a "good" result, so the skill only had to add repeatability. The guide "Deploying Claude across your organization" uses this case, from Jamf, to show the move from Level 1 (a finished deliverable from real work) to Level 2 (that work encoded as a skill).